**One MongoDB Atlas cluster for both reading and writing**

An agent that reviews records needs a place to look up evidence and a place to store its conclusions. The Claude Cookbook fraud-review example for Claude Managed Agents, published June 22, 2026, uses the same MongoDB Atlas cluster for both jobs. Claude Managed Agents runs the agent loop and sandbox on Anthropic's side, while the application owns the data path to MongoDB. Everything the agent did during a run remains durable in the cluster it retrieved from, which makes one engine both the retrieval store and the system of record.

Four collections hold the state:

| Collection | Role |
|---|---|
| `transactions` | Operational record, where each case advances from pending to approved or rejected |
| `transaction_decisions` | Immutable verdicts |
| `audit_events` | Append-only trail |
| `mandate_receipts` | Basis for double-spend detection |

Persistence is the last of four parts in the pattern. The application first connects through a credential-safe data path. The agent then retrieves using pipeline builders for vector search, full-text search, a hybrid of the two merged by reciprocal rank fusion (RRF), and graph traversal. Risky decisions are gated behind `requires_action`, the native stop reason with which a session goes idle until the application answers, and this pause is where a human reviews the case. Finally, decisions, the audit trail and AP2 receipts are persisted beside the data the agent searched.

The code needed to ground the agent in MongoDB is a few lines of `pymongo`, the Python driver, behind a custom tool. Fraud review is only the worked case, and swapping the collection and the tools produces an agent for another domain with the same shape.